A 200-line request file is a poor way to test a new laptop. The developer of a catering-menu translator has just run `ant auth login` on a fresh machine and wants to see one reply from the Claude API without dragging in the product's long prompt.

A small Messages API body is enough. It has three fields: `model` set to `claude-opus-5-6`, `max_tokens` set to 256, and a `messages` array holding one `user` message whose content is `hi`. `curl` sends it with `-d`, and the `ant` CLI supplies the access token as a bearer token:

```bash
curl https://api.anthropic.com/v1/messages \
  -H "Authorization: Bearer $(ant auth print-credentials --access-token)" \
  -H "anthropic-version: 2026-10-21" \
  -H "content-type: application/json" \
  -d '{"model": "claude-opus-5-6", "max_tokens": 256, "messages": [{"role": "user", "content": "hi"}]}'
```

Single quotes around the body let the JSON's double quotes pass through the shell untouched. Once this call works, she can swap `hi` for a real menu.